Oksana teaches bookkeeping online and films each lesson alone, speaking straight to the camera. Her latest recording drags, includes three attempts at one explanation, and shows only her face from start to finish.

A recording of one person speaking to camera is a talking-head recording, and the Descript plugin for Claude includes edit-talking-head-video for it. The plugin's Claude marketplace listing says it turns a raw talking-head recording, like a vlog, tutorial, or course lesson, into a finished video. It removes retakes and filler words and tightens the pacing, which addresses her repeated attempts and slow stretches. It also adds layouts, lower-thirds (text in the lower part of the frame), and b-roll (supporting footage), giving the lesson more to show than her face. Oksana describes the edit in Claude, from which Descript is directed.